# Two layers of control in the Microsoft 365 connector for Claude

The Microsoft 365 connector lets people ask Claude about their Outlook, SharePoint, OneDrive, and Teams content. It works through tools, and two layers decide whether Claude can use a given tool.

The first layer belongs to Microsoft. Each tool needs a Microsoft permission, and Claude can use the tool only when the tenant, meaning the organization in Microsoft Entra, has approved that permission.

The second layer sits in Claude and exists on Team and Enterprise plans, where each tool can be limited or blocked for the whole organization. When no limit is set, members decide how Claude uses the tool, except where Anthropic limits or blocks it.

Two of the organization's settings restrict a tool. **Always ask**, which was previously named **Needs approval**, makes Claude ask at least the first time it uses the tool in a conversation, and members can't pick **Always allow** for that tool. **Blocked** stops Claude from using the tool through this connector for any member. A member can still choose something stricter for themselves than the organization's setting.

Limits can be changed later. Selecting **Always ask** or **Always allow** turns a blocked tool on, and the **X** (**Use connector default**) in the tool's row undoes the organization's choice.

The second layer deserves attention for write tools, which let Claude change content for members, for example by sending email or editing files. Team and Enterprise organizations that first added the connector after November 9, 2026 have write tools on by default. An organization that added it earlier may have some or all of them on already and should look at each tool's setting to see which.